**`server.config` or outside it?**

*Question:* Terse one: self-hosted Claude Managed Agents upgrade, some items are server settings and some are marked Kubernetes. Same place in my YAML?

*Answer:* No, they go in different places. On Kubernetes, a server setting belongs under the `server.config` key of the server values file, `cma-server-values.yaml`. An upgrade item marked Kubernetes names a chart value, which is a value for the Helm chart, and chart values go outside `server.config`. On Docker Compose, server settings go in `compose.config.yaml`. Take `workflows.enabled`, which controls dynamic workflows in 0.20.0: a Kubernetes operator sets it under `server.config`, and a Compose operator sets it in `compose.config.yaml`. During an upgrade, edit the copies in the new release's directory unless the item says otherwise.